Two values in a Zoom Video SDK app are supplied at runtime: an identifier for the session or topic, and the display name a user has in that session. The app workflow creates the identifier, while the app's user profile or context provides the name. The Zoom plugin's Video SDK reference in the anthropics/knowledge-work-plugins repository calls them `VIDEO_SDK_SESSION_NAME` and `VIDEO_SDK_USER_NAME` respectively.